**`/v1/environments` just defines where my agent runs. Does it really share the data handling terms of agent memory?**

Yes. The data handling terms published for Claude Managed Agents memory (memory stores, the beta feature that persists information across sessions) name three applicable endpoints:

* `/v1/agents`
* `/v1/sessions`
* `/v1/environments`

Two terms apply to that group. First, it is not eligible for HIPAA, a status that extends to all Managed Agents sub-features. Second, it is not eligible for zero data retention (ZDR), except for self-hosted Managed Agents under Legacy ZDR. Sessions are also stateful resources, so their transcripts persist until you delete them. `/v1/environments` and `/v1/agents` are listed right alongside `/v1/sessions`, under the same terms.